New outcome values may appear for dynamic workflow runs in Claude Managed Agents (beta), and a client shouldn't break when they do. An error category it has never seen is still a failure, to be handled generically, with the outcome remaining `"error"`. An outcome it has never seen still means the run is over, having ended in some other way. For failures, the one-sentence explanation in `result.error.message` is server-authored, free of anything from the run, and fine for logs. The category lives in `result.error.type`, and the outcome, checked ahead of everything else, is `result.type`.